# How the Slack × Claude Managed Agents bridge passes messages without a database

The `managed-agents/slack` example in Anthropic's claude-quickstarts repository lets a Slack user @mention a Claude Managed Agent and receive the answer in the same thread. A small server, the bridge, connects the two services through two webhooks. Slack posts to `/slack/events` when the bot is mentioned, sending `channel`, `ts`, `thread_ts`, `user` and `text`. Anthropic posts to `/managed-agents/webhook` when the agent's session goes idle, sending only the session ID. Both are signals carrying IDs, and the agent's output is in neither of them.

Anthropic keeps its `session.status_idled` payload thin on purpose: it is just `{type, id}`. The quickstart's skill.md calls the webhook "a doorbell, not a delivery" and states the rule as "Push the signal, pull the data." After the doorbell rings, the handler calls `sessions.retrieve(id)` to get the session's metadata and `sessions.events.list(id)` to get the output.

A bare session ID says nothing about which Slack thread is waiting, so the bridge writes the route onto the session when it creates it:

```
metadata: {slack_channel, slack_thread_ts, slack_team}
```

At idle time it reads those keys back and calls `chat.postMessage` on exactly that thread. Because the metadata is the entire routing state, the bridge stores no route of its own, which is what makes it stateless.

Slack's timing forces the work into two halves. Any event that gets no 2xx response within 3 seconds is retried, so the bridge must answer before the session finishes. Its Slack handler verifies the signature, dedupes on `event_id`, starts `kickoffAgentSession()` without awaiting it, and returns 204 immediately.